Ingrid leads a platform team and sends off many parallel Claude Code jobs in a sitting. She wants them all to begin with the same model and permission choices, and she needs a shared library folder next to her repository included as well.

Agent view, opened with `claude agents` in an interactive terminal, is where Claude Code monitors and dispatches parallel background sessions. The command accepts `--permission-mode`, `--model`, `--effort`, or `--agent` to set defaults for dispatched sessions, so Ingrid passes her choices when she opens the view.

It also accepts `--settings`, `--add-dir`, `--plugin-dir`, and `--mcp-config`, like the top-level `claude` command. For the shared folder she uses `--add-dir`:

```bash
claude agents --add-dir ../shared-lib
```

The first group of flags sets session defaults, and the second group mirrors options of plain `claude`.